**Q: I'm putting together a small internal report on how much each of our connectors gets used. Is there a Claude API call that breaks usage down by connector, and does it hand everything back in one response?**

The Claude API has an endpoint for this among its organization analytics endpoints, named Get Connector Usage. You call it with an HTTP GET request:

```
GET /v1/organizations/analytics/connectors
```

It reports usage per connector, and the period it covers is a given day. As for the second part of your question, don't count on a single response holding everything. Get Connector Usage uses cursor-based pagination, meaning that results are divided into pages and a cursor marks your position as you move from one page to the next. Your report code should be ready to follow that cursor through the pages for the day you asked about.